`HttpStatusCode.TooManyRequests` is missing on netstandard2.0, and it once caused a bug in the Anthropic C# SDK (anthropics/anthropic-sdk-csharp). A compile guard placed around it silently disabled retries on HTTP 429 responses for every netstandard2.0 consumer. CLAUDE.md cites the incident as a reason not to compile behaviour out on one target, and notes that a cast would have kept the retries:

```csharp
(HttpStatusCode)429
```